**How many Quality Register rows does one `inspection-to-capa` run create, and how do I know the register was updated?**

One. The Quality Register is the Claude for Manufacturing plugin's Quality command-center page of open corrective actions, and the chain writes no row of its own. `ncr-writeup` writes the row at step 2 and `root-cause-capa` adds the 8D report's fields at step 6, both keyed `<site>_<ncr_ref>`.

The chain reports the register once, at the end. It is reported as updated only when a publish returned a URL in that run, and it is never reported as shared. Otherwise the chain gives the fallback with "The Quality Register was not updated: [reason]."